**Q: So this is driving me a bit crazy. My server logs a 200 for the Claude Office add-in's request, but the add-in acts like it got nothing. What's going on?**

CORS is the likely cause. The claude-for-msft-365-install bootstrap guide calls it the most common reason for "it's not working." The Claude Office add-in runs as a browser inside the Office taskpane, so every fetch happens browser-side: `bootstrap_url`, each `mcp_servers[].url` and each `skills[].url`. Each response needs this header:

```
Access-Control-Allow-Origin: https://pivot.claude.ai
```

Without it, the server returns 200, but the browser blocks the response before the add-in sees a byte. Nothing in the add-in's logs explains why.